# Textbook passage: how an application span becomes the parent of a Claude API span in C#

An OpenTelemetry trace is a tree of spans, where each span records a piece of work and can contain others. In .NET, an application opens a span by calling `StartActivity` on an `ActivitySource`. When the Anthropic C# SDK is called while that span is open, three levels result: the application's span holds the SDK's span, and the SDK's span holds the Claude API's span.

Session events illustrate this. The call below, under the SDK's `Beta` namespace, sends a `user.message` event held in `parameters` to the session identified by `session.ID`.

```csharp
var source = new ActivitySource("MyService");

using (source.StartActivity("summarize_issues"))
{
    await client.Beta.Sessions.Events.Send(session.ID, parameters);
}
```

Because the send lies within the `using` block, `summarize_issues` is the outer span. One registration is required: the tracer provider, which collects spans by source name, must list `"MyService"` through `AddSource` beside `com.anthropic.sdk.csharp*`.

A program that uses raw HTTP or another vendor's client supplies the link itself, by writing the active span's trace context into the headers of the request:

```csharp
new TraceContextPropagator().Inject(new PropagationContext(Activity.Current?.Context ?? default, Baggage.Current), request, (carrier, key, value) => carrier.Headers.Add(key, value));
```

Here the context comes from whichever `Activity` is current, with `default` substituted when there is none, and it is combined with `Baggage.Current`. The lambda adds each key and value to the request's headers.